A newspaper's IT lead tries to adjust how one plugin installs for the copy desk in Claude Desktop 3P but can't find where to do it. He also wonders what happens to an editor whose two groups disagree about that plugin.

He needs the **Installation by plugin** tables in the Enterprise Admin Console. They sit under **Plugin marketplaces** in the group's permission policy, and only while **Also include the organization’s marketplaces** is selected. One table appears for each organization-wide marketplace that the policy doesn't list itself, so a marketplace copied into the policy has none.

When a user's groups set different levels for a plugin, the first in this order applies: **Required**, **Added by default**, **Available**, **Not available**. An editor with **Available** and **Not available** gets **Available**. Every device must first be on Claude Desktop 20.3155.0 or later, because earlier versions add no plugins from a marketplace with such a level.